**Entity descriptions as disambiguation context**

The one-line entity descriptions in the Claude Cookbook knowledge graph guide are written during extraction by `claude-haiku-5-5` and reused during entity resolution, the step in which `claude-sonnet-5-5` clusters names that refer to the same thing. Each name is sent together with its description, which gives the resolver context for telling namesakes apart. "Armstrong — first person to walk on the Moon" and "Armstrong — jazz trumpeter" share a name but should not merge. The Python pipeline's extraction schema reserves a field for this text, with `EntityType` limited to five labels:

```python
EntityType = Literal["PERSON", "ORGANIZATION", "LOCATION", "EVENT", "ARTIFACT"]

class Entity(BaseModel):
    name: str
    type: EntityType
    description: str
```